**Q: Our pricing system exists but isn't hooked up yet. I should flip its config switch off in the meantime, right?**

No. Under the `/scaffold-commerce-agent` rules for `anthropics/commerce-agents`, switches go off only for absent systems, which the business doesn't have at all. A system that is not yet wired keeps its switch on. On a merchant agent, where pricing lives, the backend method raises `ChangeNotApplicable` naming the system. On a shopping agent, the method raises and the executor answers that the tool is temporarily unavailable. A related case is a live system whose flow is not indexed: reads call the system, but the merchant `stage_*` methods raise `ChangeNotApplicable`. Each stub carries a TODO.